**Claude for Financial Services: An Overview**

Claude for Financial Services is Anthropic's offering for four kinds of institution: banks, insurers, asset and wealth managers, and fintech firms. It is a package with several parts. Claude's models, Claude's apps, financial data plugins, and implementation support are brought together, and the stated goal is to help firms serve clients, analyze markets, and manage risk faster.

The work it supports covers both research and drafting. Finance teams can use it for due diligence, market research, and competitive benchmarking. They can also build financial models with audit trails and draft investment memos and pitch decks. Anthropic describes one division of labor for all of these tasks: "Claude does the assembly, and the professional keeps control of the judgment calls."

The data side rests on pre-built connections. These include LSEG, FactSet, S&P Global (Capital IQ), Morningstar, PitchBook, Moody's, Dun & Bradstreet, Daloopa, Box, Databricks, and Snowflake. A firm is not limited to that list, because it can connect its own internal data as well. According to Anthropic, Claude cites its sources so that teams can check the work.

Implementation support has three components. A customer deploying Claude for Financial Services gets a dedicated financial services solutions team, along with tailored onboarding and training. For enterprise-wide rollouts, consulting partners are available, such as Accenture, Deloitte, KPMG, PwC, and Slalom.